Before recommending a memory add-on to his students, a coding bootcamp instructor named Tomás wants an inventory of its parts and what each one does.

The Cognee Memory plugin, which gives Claude Code a Cognee knowledge graph memory, includes seven named components:

- `cognee-code` indexes a repository into Cognee's code graph and queries it.
- `cognee-digest` summarizes the user's own coding-agent sessions over several days.
- `cognee-forget` removes data from Cognee memory.
- `cognee-remember` stores data permanently in the knowledge graph.
- `cognee-search` searches Cognee memory.
- `cognee-standup` builds a status update from recorded sessions.
- `cognee-recall` searches memory to retrieve relevant context.

Tomás can group them for his class by job. One stores, one deletes, two search, two report on past sessions, and one handles the structure of code.